An error-free load is the whole pass criterion when you check a self-hosted Claude Managed Agents database backup. The load goes into a separate, second database, and the live deployment continues to run during it. This procedure is the backup test, and it finishes by deleting the second database. No server should be started against that copy, because it would replay turns that were unfinished in the backup, send calls to your inference provider and MCP servers, and possibly remove stored Files API files.